The Owner of a Claude Team plan workspace at a small architecture practice heard from a peer that Claude has a switch deciding whether staff see detailed breakdowns of their own activity. She has searched her settings twice without finding it.

The switch is the Member analytics toggle, and it doesn't appear for her plan. It is available only to Claude Enterprise organizations on usage-based billing; Team plan organizations and seat-based Enterprise organizations don't get it.

Where it exists, the toggle controls whether members see the hourly view and the usage breakdowns in Settings > Usage. Her peer, whose company is on usage-based Enterprise billing, sets it once, because the setting applies to the whole organization rather than to chosen people.